**Three levels of skill testing in Anthropic's skills guide**

Anthropic's Complete Guide to Building Skills for Claude describes three levels of rigor for testing a skill. The first is manual testing in Claude.ai, where the author runs queries directly and observes behavior, which needs no setup and allows fast iteration. The second is scripted testing in Claude Code, which automates test cases so that validation can be repeated across changes. The third is programmatic testing via the skills API, in which the author builds evaluation suites that run systematically against defined test sets.